**Fixing a weak intake before drafting a demand letter**

A demand letter draft depends on the quality of the intake behind it, so a thin intake has to be improved at the intake step. In the litigation-legal plugin of Anthropic's claude-for-legal repository, that step is `demand-intake`, and Claude is told to return the user there when the intake lacks substance. Rewriting the intake during drafting is outside the job of `/demand-draft`, the skill that reads the intake and produces the letter.